**Five minutes or one hour: how long a Claude cache entry lasts**

Five minutes is the time-to-live that a Claude prompt cache entry receives when its marker says only `"type": "ephemeral"`. An application that wants the entry to last an hour states this explicitly by adding `"ttl": "1h"` to `cache_control`. The Python SDK request below does so on a system prompt block:

```python
response = client.messages.create(
    model="claude-opus-5-6",
    max_tokens=16000,
    system=[{
        "type": "text",
        "text": "You are an expert on this large document...",
        "cache_control": {"type": "ephemeral", "ttl": "1h"}
    }],
    messages=[{"role": "user", "content": "Summarize the key points"}]
)
```